**Design note: who benefits from placing MCP in the middle**

*Position.* The Model Context Protocol (MCP) sits as a standardized protocol between two groups of software. The first group is AI applications: chat interfaces, IDEs and code editors, and other AI applications. The second group is data sources and tools: data and file systems, development tools and productivity tools. On both sides of the protocol, data travels in both directions.

*Benefits by role.* What MCP offers depends on where a party sits in the ecosystem.

- **Developers** spend less time and face less complexity. This holds for building an AI application or agent, and it also holds for integrating with one.
- **AI applications or agents** get to reach an ecosystem of data sources, tools and apps. Their capabilities grow as a result, and the end-user experience gets better.
- **End-users** work with AI applications or agents that are more capable. These can access the user's data and can act on the user's behalf when necessary.

*Applying this to a proposal.* Consider a team that maintains a code editor with AI features and wants it connected to a file system and a productivity tool. The editor belongs to the AI application group, while the file system and the productivity tool belong to the data sources and tools group. The team's engineers are the developers in the list above, the editor is the AI application, and the people who write code in it are the end-users.